**How do I keep reminding Claude of its role deep into a long agent run now that I can't write those reminders in its voice?**

Periodically refreshing or injecting context is called context hydration. Doing it through prefill, a partial assistant message on the last turn, returns a 400 error on Claude 4.6 and later models and Claude Mythos Preview.

For very long conversations, take the reminders you used to prefill and inject them into the user turn.

A more complex agentic system has two further routes to consider. You can hydrate through tools: expose a tool that contains the context, or encourage Claude to use it, based on a heuristic such as the number of turns so far. You can also add the refreshed context during context compaction.